The `description` of a specialist agent in Claude Managed Agents (beta) is written for the coordinator, which chooses whom to spawn from each roster entry's name and description. It should cover what the specialist does, which inputs to hand it and what it reports back. A concurrency reviewer's description, passed to `client.beta.agents.create` in Python, covers all three and adds that several copies can review the same change independently:

```python
description="Read-only reviewer for race conditions, deadlocks, lost updates, and retry/idempotency bugs. Give it the changed file paths and the invariants that must hold; it reports findings with file:line evidence. Spawn several on the same change for independent reviews."
```